A student or faculty member with a question about Claude for Education has two routes to help. The first is looking up the answer in the Claude Help Center (support.claude.com), and the second is raising the question through university support channels. Direct assistance goes to the account's Primary Owners and Owners, and the team that provides it is Anthropic Support.